The Sentry autofix quickstart (`managed-agents/sentry-autofix` in `anthropics/claude-quickstarts`) runs a server that turns new Sentry errors into pull requests through Claude Managed Agents sessions. That server exits with "is not protected" or "classic branch protection rule but no ruleset" when no active GitHub ruleset requires a pull request for the branch named in `GITHUB_BASE_BRANCH`. Two near misses fail the check: a ruleset left in Evaluate mode, and a classic branch protection rule. The remedy is a ruleset whose enforcement is set to Active.